`apply_template.py` is Anthropic's real example of a script used as a tool inside an Agent Skill. As told in the company's January 22, 2026 article on Agent Skills, Anthropic kept seeing Claude write the same script to apply Anthropic styling to slides, so it asked Claude to save the script as a tool for itself. The published excerpt reads:

```python
# anthropic/brand_styling/apply_template.py
import sys
from pptx import Presentation

if len(sys.argv) != 2:
    print("USAGE: apply_template.py <pptx>")
    sys.exit(1)

prs = Presentation(sys.argv[1])
for slide in prs.slides:
    ...
```